A process server leaves an envelope at the front desk of a furniture maker, and the company's lone in-house lawyer needs to know what kind of legal demand it is before deciding anything else.

The `/subpoena-triage` skill in the litigation-legal plugin, part of Anthropic's claude-for-legal repository, has Claude classify the document as one of five types: a civil third-party document subpoena, a third-party deposition subpoena, a party subpoena, a regulatory civil investigative demand (CID), or a grand jury subpoena. Classification matters because the types carry different rules.

The label does not settle the details. The skill has Claude research the forum's rule first, in its Step 0 (FRCP 45 in federal court, the state equivalent otherwise), and confirm the specifics against that rule. The lawyer gets a draft for attorney review, not a legal conclusion.